A furniture workshop's backend team ships changes to its order tools every few weeks, sometimes renaming one or regrouping several. The developer who owns the workshop's order agent wants to know what to add to the release checklist so that per-tool restrictions keep working.

The agent runs on Claude Managed Agents on Amazon Bedrock (beta) and gets MCP tools from an AgentCore Gateway. An entry in the MCP toolset's `configs` (C#, Go: `Configs`) takes effect only if it carries the tool's exact name from the gateway's tool list. Those names have the form `<target>___<tool>`, where the target is what sits behind the gateway, so changing either part changes the name. Moving `cancel_order` from a target called `orders` to one called `sales` turns `orders___cancel_order` into `sales___cancel_order`.

A stale name raises no error. The checklist item is to recheck every entry's name whenever the gateway's targets or tools change.